# Design note: scope of stream recovery in a Claude chat app

**Approach.** The app streams replies from the Claude Messages API with the Python SDK and Claude Opus 5.5, saving text as it arrives. After an interruption it opens a new stream with two user messages. One holds the original `question`. The other holds `saved`, the received text minus its last word, with a request to continue. The new text accumulates in `rest`.

```python
with client.messages.stream(
    model="claude-opus-5-5",
    max_tokens=1024,
    messages=[
        {"role": "user", "content": question},
        {
            "role": "user",
            "content": f"Your previous response was interrupted and ended with {saved} Continue from where you left off.",
        },
    ],
) as stream:
    rest = ""
    for text in stream.text_stream:
        rest += text
```

**Multi-turn conversations.** The request above suits a single question. Once a chat has several turns, the resume request must also carry the earlier messages of the conversation. The latest question and the saved text are not enough alone.

**Model support.** Recovery through a second user message requires Claude 4.6 or a later model. If the app ever runs on an earlier model, the design should follow the error recovery guidance in the streaming docs instead.

**Content support.** The method resumes text and nothing else. This limit matters for a planned feature that gives Claude tools. The Messages API can stream tool calls when an app provides tools, and the Claude Academy lesson "Streaming tool calls: No more frozen spinners," in the course Tool use with the Messages API, shows how. The text-resume path described here stays restricted to text replies.